**Two ways to mark a prompt for caching in PHP, compared**

A cache marker tells the Claude API where the reusable part of a prompt is. The Anthropic PHP SDK lets you attach the marker to a block yourself or hand the placement to `messages->create(...)`.

*Explicit placement.* Send `system:` as an array of text blocks and put `cacheControl` on the last one. Array shapes with camelCase keys are the idiomatic way to write this in PHP.

```php
$message = $client->messages->create(
    model: 'claude-opus-5-6',
    maxTokens: 16000,
    system: [
        ['type' => 'text', 'text' => $styleGuide],
        ['type' => 'text', 'text' => $productCatalog, 'cacheControl' => ['type' => 'ephemeral']],
    ],
    messages: [['role' => 'user', 'content' => 'Write a blurb for the blue kettle']],
);
```

This form shows the reader precisely which block carries the marker. The same array can also ask for a one-hour time to live (TTL): write `'cacheControl' => ['type' => 'ephemeral', 'ttl' => '1h']` on the block.

*Automatic placement.* `$client->messages->create(...)` also accepts `cacheControl:` as a top-level argument. With it, the marker lands on the last cacheable block of the request, and no block needs a key of its own. It suits code where the last cacheable block is the one you would have picked anyway.

*Checking either one.* Both approaches are confirmed from the response's usage object:

```php
printf(
    "created=%s read=%s\n",
    $message->usage->cacheCreationInputTokens,
    $message->usage->cacheReadInputTokens,
);
```

`cacheCreationInputTokens` and `cacheReadInputTokens` are the two properties to inspect when you want evidence that requests are hitting the cache.